# Decision guide: `"error"` or `"drop_block"` on Claude Fable 5.2

Claude Fable 5.2 accepts a returned `thinking` block only if the `system` prompt, `tools` and messages before it are unchanged. This is the prefix check, and `prefix_mismatch_behavior` decides what happens when it fails.

**Step 1: Is the decision yours?** Skip this guide if Claude Code, claude.ai, Claude Managed Agents or the Claude Agent SDK keeps your conversation history, because nothing changes for you. Continue if your own code builds the `messages` array.

**Step 2: Have you removed the cause?** Make the history append-only, hold `system` and `tools` fixed for the session, and run the prefix check failure test against `claude-fable-5-2` while production traffic is still on the old model.

**Step 3: Pick the production value.**

| Situation | Value | Result of a mismatch |
|---|---|---|
| A mismatch can only mean a bug in your code | `"error"` (default) | 400 error |
| You know of an edit and are still fixing it | `"drop_block"` | Affected blocks are dropped, and the request continues without that reasoning |

`"drop_block"` needs the `thinking-binding-controls-2026-08-01` beta header. Use it as a stopgap only, since dropping blocks can raise output tokens.

**Step 4: Know which drops are separate from this choice.** The API also discards Claude Fable 5.2 blocks when a router switch, a client-side retry or a classifier refusal fallback hands the conversation to a model that can't read them. That request succeeds, and the dropped input tokens aren't billed. The beta header has a second job here: with it, `input_transformations` lists each such block with `reason: "model_binding_mismatch"`. Blocks that a different account produced are dropped too, so replay a stored conversation through its original account or one linked to it.